**Internal audit guide: evidence to request for each Agent Skill lifecycle step**

Use this guide to check whether an organization manages its Agent Skills (directories of instructions for Claude, built around `SKILL.md`) according to the six-step enterprise lifecycle on Claude Platform. Pick a deployed Skill and follow the steps in sequence.

1. **Plan.** Ask why this workflow was chosen. Acceptable grounds are that it is repetitive, is prone to error, or requires specialized knowledge. Ask which organizational role it was mapped to.
2. **Create and review.** Ask for the security review and the evaluation suite that preceded approval.
3. **Test.** Ask for results with the Skill alone and alongside existing Skills.
4. **Deploy.** Confirm that the Skill was uploaded through the Skills API, which provides workspace-wide access. Then look it up in the internal registry, where purpose, owner, and version should be documented.
5. **Monitor.** Ask how usage patterns are tracked and how user feedback is collected. Ask when evaluations were last rerun, since periodic reruns detect drift or regressions as workflows and models evolve. Don't request a usage report from the Skills API, because analytics aren't currently available there. The evidence to look for is application-level logging of which Skills were included in requests.
6. **Iterate or deprecate.** For each promoted version, ask for a passing run of the full evaluation suite that predates the promotion. Look for Skills overdue for an update, either because the workflow changed or because scores declined. Look also for Skills that should be deprecated, where evaluations consistently fail or the workflow no longer exists.